Your own uploads, together with the files of any session that you can read, make up everything that you can reach under the restricted file rule of self-hosted Claude Managed Agents. Say Tomás uploaded a chart and can read one of Aiko's sessions. He reaches his chart and that session's files, but not an unrelated document that Aiko uploaded. Two roles share this rule in the Files API preview, `developer` and `user`, so the result for Tomás is identical under either. An administrator would reach all of those files.